Each work item on a Claude Managed Agents self-hosted environment carries a credential scoped to one session. The worker inside that session's container runs on it and also uses it for memory stores, which it downloads and syncs. Your orchestrator must keep the value out of every log and hand it to no sandbox other than the one serving the matching session. On the polled item the credential is `work.secret`, and the container receives it as the environment variable `ANTHROPIC_WORK_SECRET`.